**What actually happens after I hand a single AI agent a task? And how does it know when to stop?**

It runs a continuous loop. Anthropic's guide "Building effective AI agents" describes a single-agent system as one where an AI-powered agent perceives the environment, decides next steps and acts to accomplish a goal. The typical interaction starts with a user giving the agent a task. The agent then formulates a plan, executes actions based on its available tools, observes the results and adjusts its approach based on feedback. It repeats that cycle until the task is completed or it hits a stopping condition, such as "pause here for human review."